Waiting for an exception to reveal a cut-off answer is a mistake in Python code for the Claude Messages API. Reaching the token limit still counts as success, so the SDK returns a response object and the `anthropic.APIStatusError` handler, which exists for failed requests such as a 429 or 500, is not where truncation shows up. Detect it by comparing the returned `stop_reason` with `"max_tokens"`.

```python
response = client.messages.create(
    model="claude-opus-5-6",
    max_tokens=1024,
    messages=[{"role": "user", "content": "Write a long product guide."}],
)
truncated = response.stop_reason == "max_tokens"
```